In-context processing is what a Claude project uses when it can, because that gives optimal performance. The amount of knowledge in the project determines when Claude moves to a different approach, and the choice is made automatically instead of by the person using the project. For Pro, Max, Ultra, Team, and Enterprise subscribers, the approach that takes over near the context window limit is retrieval augmented generation, or RAG.